To vary Claude's available tools over a Messages API conversation while the prompt cache survives, list the complete tool set in `tools` on the first request and never edit the array. Availability is then adjusted from inside the conversation. Offering a tool takes a `tool_addition` block, and taking one away takes a `tool_removal` block. This pattern, mid-conversation tool changes, is in beta and needs `inline-tools-2026-09-15` or `mid-conversation-tool-changes-2026-07-01` as a header. An offer is written as:

```json
{"type": "tool_addition", "tool": {"type": "tool_reference", "name": "get_weather"}}
```